**Annotated listing: the download loop for Claude Managed Agents session files (Java SDK)**

This loop saves the downloadable files of a Managed Agents session (beta) to local disk. The numbered comments match the notes under it.

```java
var outDir = Files.createDirectories(Path.of("session_files", session.id())); // 1
var page = client.beta().files().list(FileListParams.builder()
    .scopeId(session.id())                                                    // 2
    .addBeta("managed-agents-2026-04-01")
    .build());
for (var entry : page.autoPager()) {
    if (!entry.downloadable().orElse(false)) continue;                        // 3
    try (var download = client.files().download(entry.id())) {                // 4
        Files.copy(download.body(), outDir.resolve(entry.id()),               // 5
            StandardCopyOption.REPLACE_EXISTING);
    }
    System.out.println(entry.id() + " " + entry.filename());                  // 6
}
```

1. Each session gets its own directory under `session_files`, named after the session ID.
2. `scopeId` ties the listing to one session, and the request carries the beta value `managed-agents-2026-04-01`. The `for` loop walks the results through `autoPager()`. Timing matters at this point: after a session goes idle, a few seconds can pass before its output files show up in the list.
3. Outputs share this list with the files that you mounted into the session, so a filter is required. Since `downloadable()` is optional, `orElse(false)` decides the missing case, and such an entry is skipped.
4. The namespace changes here. Upload and list use `client.beta().files()`, but the download is `client.files().download(...)`. Try-with-resources closes it when the block ends.
5. The content comes from `download.body()`, and the local name is the file ID. `REPLACE_EXISTING` lets the copy overwrite a file already saved under that ID.
6. The filename appears only in the printed line. Either the agent or whoever uploaded the file picked that string, so it serves as a label beside the ID and is never used to build the path.